Say a Claude Tag Bundle lists `acme-labs/*`, `acme/api` and `acme/web` as writable and `acme/docs` as read-only, and `acme/api` should switch sides. A repository can't be on both lists, so it leaves one and joins the other in a single request. With the Python SDK and the beta Claude Tag API (Claude Enterprise only), pass `repositories` and `read_only_repositories` together to `update`:

```python
client = anthropic.Anthropic()

client.beta.organization.claude_tag.bundles.repositories.update(
    "capp_011CZkZjLP1cWxj5EtMmdgbq",
    repositories=["acme-labs/*", "acme/web"],
    read_only_repositories=["acme/api", "acme/docs"],
)
```